The Bundle repositories endpoints of the Claude Tag API get and update the GitHub repositories of a Claude Tag Bundle, which can give Claude repository access wherever it is attached in Slack. The API is in beta and limited to Claude Enterprise organizations. This Python SDK example gets a Bundle by its `capp_` ID and prints the write access list. It needs an Enterprise Admin API key in `ANTHROPIC_API_KEY` with the `read:claude_tag` scope.

```python
client = anthropic.Anthropic()

result = client.beta.organization.claude_tag.bundles.repositories.retrieve(
    "capp_011CZkZjLP1cWxj5EtMmdgbq"
)

for repository in result.repositories:
    print(repository)
```